To confirm that repeat consultations are reusing earlier work, inspect the advisor's entries in `usage.iterations` on responses that use the Claude API's advisor tool (beta). From the second `advisor_message` iteration onward, `cache_read_input_tokens` should be above zero. Reads are possible because the advisor model's prompt only grows at the end, one segment per call, leaving the earlier part unchanged. One call stores an entry, and the next is charged just for the delta beyond it. This is advisor-side caching, enabled by `caching` on the tool definition.